**Reference card: certificates and tokens for MCP connections in self-hosted Claude Managed Agents**

Two kinds of material sit outside the agent definition when the self-hosted server connects to a Model Context Protocol (MCP) server for tools.

**OAuth tokens**

Tokens belong in an `mcp_oauth` vault credential. Storing it requires an encryption key or a secret manager, and without either the credential is refused. Kubernetes and Docker Compose installs set the key. Refreshing requires the token endpoint's exact hostname in `mcp.allowed_hostnames`. If it is absent, no refresh can happen, and the agent's access ends when the access token expires.

**A private certificate authority's certificate (`ca.pem`)**

Supply it before allowing the MCP host, and check for an existing setting first.

| Install | Setting to check | If already set |
|---|---|---|
| Kubernetes | `server.trustedCA.configMapName` in the server values file | Add the certificate to that ConfigMap's `ca.pem` |
| Docker Compose | `SSL_CERT_FILE` in `.env` | Add the certificate to the named file |

With the Kubernetes value unset, make it `cma-trusted-ca` and run:

```bash
kubectl -n cma-server create configmap cma-trusted-ca --from-file=ca.pem
```

With the Docker Compose variable unset, keep `ca.pem` beside `docker-compose.yml`, run `chmod go+r ca.pem`, and uncomment the mount to `/etc/cma-server/ca.pem`. A `cma-server` service with its own `volumes:` list needs the mount there too. Add `SSL_CERT_FILE=/etc/cma-server/ca.pem` to `.env`, then recreate the container:

```bash
docker compose up -d --force-recreate cma-server
```

Run that command with the `COMPOSE_FILE` value or `-f` options that started the stack, in a terminal free of `ANTHROPIC_`, `CMA_`, `SSL_CERT_`, and proxy variables.